**Giving a coding agent MCP connections through `mcpdo`**

A coding agent can extend its toolset with the MCP server connections that it holds in the experimental `mcpdo` client. To do that well, it has to know to relay a sign-in URL and to answer a server's mid-call question that is parked on the daemon (a parked elicitation). This knowledge comes packaged as an agent skill in `@modelcontextprotocol/inspector`, which `npx skills add modelcontextprotocol/inspector --skill mcpdo` installs.